# Rolling back self-hosted Claude Managed Agents: Docker Compose and Kubernetes compared

A rollback that restores a database backup must keep sandboxes off until paused agents are paused again. Three moments differ by platform.

## Starting the servers alone

*Docker Compose:* Start the `cma-server` service, adding `lb` when `docker-compose.scale.yml` is in use. The terminal must not have `ANTHROPIC_API_KEY`, `ANTHROPIC_AUTH_TOKEN`, or `ANTHROPIC_BASE_URL` set, because Compose forwards them to that service. Export `COMPOSE_FILE` if you did so for the stack. A replaced server API key goes first into `CMA_SERVER__API_KEY` in the starting release's `.env`, or the old key becomes valid again.

*Kubernetes:* Run `helm upgrade` on the server chart and resolve any failure, even with ready servers. The sandbox chart waits, as upgrading it starts sandboxes. Stopped autoscaled servers need their own two-step start.

## Finding the usual workspace retention value

This value is noted, then replaced with `0` so idle sessions keep `/workspace`. The old release's files may lack it or be out of date. On Compose, read `CMA_SANDBOX_WORKSPACE_KEEP` from the newer release's `.env`. On Kubernetes, look up `dispatcher.retentionDays` for each sandbox chart release:

```bash
helm get values <release> --namespace <namespace>
```

A temporary `0` doesn't count, so note the earlier value. When no value turns up, note `0` unless you're sure none was set.

## Reapplying the value later

*Docker Compose:* Running sandboxes stop. Run `docker compose up --build -d` in the running release's Compose directory, with the three `ANTHROPIC_` variables and `CMA_SANDBOX_WORKSPACE_KEEP` unset, and `COMPOSE_FILE` exported if used.

*Kubernetes:* Upgrade the sandbox chart with `helm upgrade` and that release's values files, working from the top directory of its archive.